An operations lead at a publishing house notices that a bucket registered with the company's Claude organization still carries a placeholder label from testing. The bucket is already active, and she is unsure whether the label can still be changed.

It can. In the Claude API, a bucket registered from the organization's own cloud account is External Storage, and Update External Storage handles its name:

```
POST /v1/organizations/external_storage/{external_storage_id}
```

The endpoint does two things: it renames External Storage, or it clears the name. It works in any status, so it makes no difference whether the storage is pending configuration, available, active or draining. She puts the storage's ID in the path, uses `POST`, and either gives the storage a better name or removes the placeholder entirely.